# Claude Code and the Entra broker: what the browser sign-in switch changes

The OS identity broker is the Microsoft sign-in component supplied by the operating system: Web Account Manager on Windows, and Intune Company Portal with the Microsoft Enterprise SSO plug-in on macOS. Claude Desktop on 3P can use it for Microsoft Entra ID sign-in. Claude Code in the terminal cannot.

An organization that manages Claude Code in the terminal from the Enterprise Admin Console, and whose connection has the sign-in flow `broker`, can turn on the switch **Allow Claude Code to sign in with the browser instead of the Entra broker**. Claude Code then uses the browser, and Claude Desktop stays on the broker. The effect depends on the kind of connection.

**A gateway or an Amazon Bedrock proxy.** While the switch is off, Claude Code can't use the gateway or proxy. Once a developer has signed in to the organization, Claude Code starts only if that developer's computer sets a provider itself. After the switch is turned on, the gateway or proxy takes the place of a signed-in developer's own provider settings and `apiKeyHelper` at the next start. Every prompt is refused until the developer approves the gateway's address and signs in with `/login`.

**In-app Workforce Identity or in-app Entra ID sign-in.** While the switch is off, Claude Code uses the organization's connection, and model requests are signed with the developer's own Google Cloud or Azure credentials. After the switch is turned on, Claude Code 2.1.345 or later refuses every prompt until the developer signs in with `/login`, and the developer's own credentials stop signing model requests. A computer whose managed settings set a cloud credential is an exception, because it keeps that credential.